Forty minutes after a bakery chain switches on its Claude ordering assistant, the developer checks the costs since launch and receives this:

```json
{"data": [], "data_refreshed_at": null}
```

Orders are flowing, so the empty list looks like a bug. It reflects the delay of Claude Platform's beta Usage and Cost Analytics API, where data typically lands within 4 hours and can take up to 24 hours. When nothing has landed yet for any part of the requested range, `data` is empty and `data_refreshed_at` is `null`. That response says nothing about whether money was spent.

Every response from `/v1/organizations/analytics/usage` and `/v1/organizations/analytics/cost` includes `data_refreshed_at`, which marks where complete data ends. The developer's code should read `null` as "not available yet" and treat figures after the timestamp as incomplete.